One customer, in one chat, may ask a question, need information looked up and want an action taken. A developer building a Claude support chatbot needs prompts, evaluations and test cases that reach all of that work. The way to get there is to take the ideal customer interaction and itemize each thing Claude should be able to do, before building starts. Anthropic's customer support agent guide describes this step as breaking the interaction into unique tasks.